**A template that waits until someone asks for it**

Kenji writes software for a newsroom. Editors want a headline-review routine available in their AI application, but they insist on starting it themselves, at the moment they judge a story ready. They do not want the model or the app making that call.

Among the building blocks, or primitives, that a Model Context Protocol (MCP) server provides, Prompts match this requirement. The MCP specification version 2026-07-28 classes Prompts as user-controlled and describes them as interactive templates invoked by user choice.

The other two primitives place control elsewhere. Resources are application-controlled, with the client attaching and managing them, and Tools are model-controlled functions exposed to the LLM. Kenji therefore defines the headline review as a Prompt on his MCP server, which leaves the decision to run it with the editor.